When a software project's workstreams are pull requests, a status page can show their dependency order by numbering the PR sequence. It can also carry live state for the PRs, their CI and their reviews, fetched with the `gh` command-line tool. Both features belong to the page built by Anthropic's project-artifact plugin, for which `gh` is optional and serves PR-driven projects.